**Q: What goes into a `statement-extract` subagent, and what comes back?**

The prospect-intake skill in Anthropic's Claude for Financial Advisors plugin gives each `claude-for-financial-advisors:statement-extract` subagent two things: one file path and the prospect's name. The subagent returns that file's accounts as a normalized record. Two kinds of annotation are already done when the record comes back. The first is data-quality flags, which cover problems such as an illegible scan or a missing cost basis. The second is inferred-vs-read marking, which separates figures that required inference, such as those computed from other numbers, from figures read directly off the file.